**Activity filtering in the tres-asc845-swap-reprice-skill**

The tres-asc845-swap-reprice-skill, from the TRES Finance plugin for Claude Code, can narrow its TRES query to transactions with particular classification activities by passing a filter:

```
tx_Classification_Activity_In: ["STAKING LOCKUP", "SWAP"]
```

When the user gives no activity tags, every activity is included. The filter has a side effect: transactions with `classification: null` are excluded whenever it is used. For that reason the skill applies it only when the user explicitly asks for it.